Sofia is porting a book club's meeting app to the Mac, with buttons to enter a discussion group, step out of it, and end all the groups at once. The Zoom plugin's breakout rooms reference covers the Zoom macOS Meeting SDK in Objective-C. After importing `<ZoomSDK/ZoomSDK.h>`, the app calls `getBreakoutRoomsController` on the meeting service returned by `[[ZoomSDK sharedSDK] getMeetingService]`, which yields a `ZoomSDKBreakoutRoomsController`, named `boController` below. `requestJoinBreakoutRoom:` joins the room with the given ID, and `requestLeaveBreakoutRoom` leaves it. `requestCloseAllBreakoutRooms` closes every room and is marked host only, so Sofia's "end all groups" button belongs on the host's screen.

```objc
// Join breakout room
[boController requestJoinBreakoutRoom:@"room-id"];

// Leave breakout room
[boController requestLeaveBreakoutRoom];

// Close all rooms (host only)
[boController requestCloseAllBreakoutRooms];
```